Older usage-pattern reports survive a new run in Claude Code because every run is saved with a timestamp in `~/.claude/usage-data/`, next to the latest version, `report.html`. They are deleted along with other session data, though: when Claude Code starts up, files older than `cleanupPeriodDays` are removed, and the default for that period is 30 days. These files are the output of the `/insights` command.